**One setting for every tool on a server**

Gustavo is connecting his school district's timetable system to an assistant through an MCP (Model Context Protocol) server that offers dozens of tools. He dreads writing a separate configuration entry for each one.

The Claude beta Messages API handles this with an MCP toolset, `BetaMCPToolset`. One object configures a group of tools from a single MCP server. It sets enabled status and `defer_loading` for all of that server's tools, and it allows optional overrides for individual tools. The `type` is `"mcp_toolset"`, and the required `mcp_server_name` names the server in 1 to 255 characters:

```json
{
  "type": "mcp_toolset",
  "mcp_server_name": "timetables",
  "default_config": {"enabled": true, "defer_loading": true}
}
```

Here `default_config` applies to every tool from `timetables`. If one tool needs different treatment, Gustavo adds an entry for it in `configs`, keyed by the tool's name.